**Why a spoken prompt to Claude fails in Office on the web**

Browser-hosted add-ins cannot access the microphone. Because of that limit, a person who opens Excel, PowerPoint, Word, or Outlook in Office on the web cannot speak prompts through Claude's own voice input. That voice input, named dictation in Claude for M365, runs only in the desktop versions of those four applications, and there only for organizations with direct Claude authentication instead of a third-party platform connection.